A developer may want to know how large a request is, and what it will cost, ahead of sending it to Claude. The same developer may also need prompt caching for system prompts and documents, caching for a conversation with many turns, or a way to submit hundreds of requests as one batch. Claude Academy teaches these four skills, one lesson each, in the course "Give Claude the right context". The module that groups them is "Count, cache, and batch".